A platform engineer for a document-sharing product needs to express rules about who owns, edits and views each folder, and the company manages authorization in Descope. The Descope plugin for Claude includes `descope-fga-schema`, a skill that authors, edits or applies a Descope FGA schema, which is the schema for authorization, written in the ReBAC/ABAC DSL. It is meant for requests to create a new FGA schema, modify an existing one, or add types, relations, permissions or conditions. She already has a schema, so she asks Claude to add a folder type with its relations and permissions, which is a modification the skill covers. Applying the finished schema is within its scope too.